Session events in Claude Managed Agents show what a session did, but they are not a complete record of Claude's input and output. When a Safety Case from Enterprise Frontier Safeguards (beta) flags a message from a session, the events might therefore lack the flagged content itself, and the reviewer should go through the whole session. Anthropic recommends keeping the session until your team has responded to the Safety Case, since deleting a session removes its events permanently.